Ingrid's team logs everything as one JSON record per line. Her Python check for Claude Code follows the habit: it prints two log records to stdout and then a line holding its actual decision. Claude Code reports a parse failure, even though every line is valid JSON.

The check is a hook that isn't async, and Claude Code has a rule for this shape of output: two or more lines that each parse as JSON on their own, the first starting with `{` and the last ending with `}`. If no line is a JSON output object that sets a field, the whole output is plain text. If one line is such an object, the output is a parse failure.

Her decision line sets a field, which triggered the failure. Ingrid fixes it by printing that object with nothing else on stdout and writing the log records elsewhere.